**What does Anthropic's CloudFormation template for Enterprise Frontier Safeguards actually create in my AWS account?**

The Enterprise Frontier Safeguards (EFS) template builds three kinds of things in the customer's own AWS account: a single S3 bucket that holds retained data, transcripts and review files; the KMS key that encrypts that bucket; and seven IAM roles that Anthropic assumes to work with it. You get all seven roles in every stack, whether or not each one is in use. That is deliberate: if you later change what you keep in the bucket, the roles for it already exist and the stack does not need an update.